A user of the Legal Builder Hub plugin who says "update my skills" or "check for updates" does not get changes applied silently. The installed community legal skills are checked for newer versions, the differences are displayed as a diff, and nothing is applied until the user explicitly approves it. In this Claude marketplace plugin, the skill responsible for that check, diff and approval sequence is auto-updater.